**Q: I've worked with plenty of data tools, so I expect I'll have to learn a query syntax before the IHME GBD connector gives me anything useful. True?**

Not true in this case. The Claude marketplace listing for IHME GBD, the connector for the Institute for Health Metrics and Evaluation's Global Burden of Disease (GBD) data, says that no special commands are required. You ask Claude your question in natural language, for example "What are the top causes of death in Nigeria?" After the first answer, you continue through follow-up questions, which can narrow the results, broaden them or challenge them. The listing phrases it as "Ask naturally, then narrow, broaden, or challenge the results through follow-up."